"I don't care about the format, just use whatever suits the job," a food truck owner named Marcus said during setup. Months later he asks what he owes for estimated taxes this quarter, and he is curious what will come back.

His stored preference corresponds to the option called "best for skill," which leaves the choice to each skill in Anthropic's small-business plugin. For the tax-season-organizer skill, that choice is the visual artifact: an HTML page in the house style. The skill gives its reason directly: "this output is a status page over accountant-bound documents." Marcus therefore gets a page showing the estimate as the lead stat tile, the assumptions table and the deadline up top, opening with the not-tax-advice line. The documents for his accountant sit behind that status view and follow the structure in `reference/output-formats.md`.